**Removing GitHub write tools entirely**

Some administrators want Claude to read from GitHub in Claude Desktop on 3P (third-party) without having any tool that writes to it. The bundled GitHub server can start with its write tools left unregistered, so that read tools are the only ones offered. The setting for this is the boolean `readOnly`, set to `true` on the GitHub entry in `managedMcpServers`.